**I'm scripting the full lifecycle of Claude Tag bundles: list, create, edit, delete. Which endpoints cover each step?**

The Claude Tag API covers all of those except deletion. A bundle is deleted in claude.ai. Under `https://api.anthropic.com/v1/organizations/claude_tag`, `GET /bundles` lists your bundles and `POST /bundles` creates one. `GET /bundles/{bundle_id}` reads a bundle's name, description and instructions, and `POST /bundles/{bundle_id}` changes them. Fields that you leave out of a change keep their values.

Two bundles can share a name, so if a create request times out or returns a `5xx` error, wait a minute and list your bundles before retrying. The API is in beta and available to organizations on a Claude Enterprise plan.